**Which side of the conversation supplies citable passages?**

Retrieved material that Claude should cite always comes from the user side of a Claude Messages API conversation. An application can hand it over up front in the user turn, or send it back as the output of a custom tool, which also travels in a user message. The assistant side may request a search with a `tool_use` block, but it cannot hold the retrieved passages, and the API rejects assistant messages that do. The block type subject to this rule is `search_result`. In Managed Agents, only the tool-result route works.